After a review turns up several problem clauses in a distribution agreement, a product counsel at a bicycle brand has to send proposed changes to the other side. He wants each change presented with the same basic pieces.

Step 6, Generate Redline Suggestions, of the `/review-contract` skill handles this. The skill belongs to the Legal plugin in Anthropic's knowledge-work-plugins repository. A redline is proposed replacement contract text. For each YELLOW (Negotiate) and RED (Escalate) deviation from the company's standard positions, Claude is told to provide four things: the current language, quoted from the contract; a suggested redline with specific alternative language; a brief rationale suitable for sharing with the counterparty; and a priority showing whether the change is a must-have or a nice-to-have in negotiation. GREEN (Acceptable) clauses need no negotiation and are only noted. Qualified legal professionals should review the suggestions, which are not legal advice.